Preserved thinking is always on in both the Messages API and Managed Agents for the Claude models that support it. The feature determines which thinking blocks (Claude's reasoning from earlier turns) the model can use when they are sent back. The supporting models are Claude Fable 5.2, Mythos 5.2, Fable 5.1, Mythos 5.1, Opus 5.6, Opus 5.5, Sonnet 5.6, Sonnet 5.5, and Haiku 5.5, and availability for each model and API depends on the platform.